**Owner type and reach values for Plugins**

Ownership of a Plugin on the Claude platform is expressed as either `"organization"` or `"user"`, since Plugins belong to the organization or to one of its members. A separate set of three strings, `"contained"`, `"privileged"` and `"remote"`, gives a Plugin's reach. In the beta organization Plugins API, the first pair forms the type `BetaPluginOwnerType` and the trio forms the type `BetaPluginReach`.